**Q: Last I heard, connectors don't work when a Claude Desktop Code session runs in WSL. If that's changed, do I install my MCP servers inside the Linux distro?**

It has changed for third-party (3P) deployments, but the servers don't run in the distro. Claude Desktop v7.37095.0 (2026-11-24) added connectors, your own MCP servers and some of the app's own tools to Code sessions in WSL for those deployments.

The connectors, servers and tools run on Windows, not in the WSL distribution. They follow the same MCP settings and tool policy as in a local session, so the rules that govern them locally also govern them in WSL. The release added only some of the app's own tools to WSL sessions, not all of them.